**Q: `Speed` has no `Beta` prefix, so I take it there's just one `Speed` type in the Anthropic C# SDK and it works everywhere?**

The missing prefix is misleading here. `Speed` is defined twice in the Anthropic C# SDK for the Claude API: once in `Anthropic.Models.Messages` and once in `Anthropic.Models.Beta.Messages`. `MessageCreateParams` is duplicated in the same way.

Choose by the client path you call. Requests sent with `client.Messages.*` take the `Speed` from `Anthropic.Models.Messages`, and requests sent with `client.Beta.Messages.*` take the one from `Anthropic.Models.Beta.Messages`. In a file that imports both namespaces, C# aliases keep the two apart:

```csharp
using NonBetaSpeed = Anthropic.Models.Messages.Speed;
using BetaEndpointSpeed = Anthropic.Models.Beta.Messages.Speed;
```

The alias names on the left are your own choice and are not SDK types.